**Q: I'm an Admin on our Team plan. Admins can see Claude Code usage analytics, right?**

Not on a Team plan. There, Claude Code usage analytics, the reports on how an organization uses Claude Code, are available to Owners and Primary Owners. The Admin role is included on Enterprise plans, where Owners, Primary Owners and Admins all have access. Enterprise access carries a seat requirement, though: a usage-based Enterprise plan requires a Chat + Claude Code seat, and a seat-based Enterprise plan requires a Premium seat. As a Team plan Admin, you would need to ask one of your Owners or your Primary Owner to look at the numbers.